Launching `claude` from a subdirectory means the copied harness hooks are not loaded, so it has to be started in the directory holding `.claude/`. Two settings also call for project-specific edits: `RESULTS_FILE` must name the results file the project really uses, and the pattern for evidence files in `track-read.sh` needs adjusting. These are the steps the README of anthropics/cwc-long-running-agents asks for before its example hooks are relied on.